**Should I store `{"role": "assistant", "content": []}` as a placeholder to keep the turns alternating?** *Now and then my async tool loop gets an empty reply.*

Leave it out. In Anthropic's Python tutorial for an async tool loop on the Claude Messages API, the helper that stores responses ignores empty content:

```python
def add_response(content: list[ContentBlock]) -> None:
    if content:
        messages.append({"role": "assistant", "content": content})
        last_results.clear()
```

`last_results` is a dict of the tool results in the newest results message, keyed by `tool_use_id`. After an empty response, no `assistant` message is added, the dict keeps its entries, and the loop continues. The results helper, `add_results`, sees a non-empty dict on its next call, so it pops the previous results message and writes one combined message in its place. No second results message appears.